The Desk Settlement Procedure, Section 9 of the fictional Acme Insurance manual in the desk_agent eval (Anthropic's claude-cookbooks repository), separates the live call from the work that follows it. Documentation, correspondence, sign-off and regulatory steps take place after the call, and they never change the verdict or the amount. These are Sections 2, 7 and 8, plus 4.1, 4.2, 5.3 to 5.5, 6.2 and 6.3. A denial is reported as DENY regardless of which role has to sign it.